**Q: We run Claude Code on Microsoft Foundry. If I set `CLAUDE_ENABLE_BYTE_WATCHDOG=1`, do I get the byte-level stall timer there too?**

No. Claude Code has two switches for its streaming watchdogs, the timers that abort a model response that goes quiet. `CLAUDE_ENABLE_STREAM_WATCHDOG` controls the event-level watchdog (no response events parse), and `CLAUDE_ENABLE_BYTE_WATCHDOG` controls the byte-level one (no bytes arrive). Each forces its watchdog on with `1` or off with `0`, but only on connection types that watchdog already covers. The byte-level watchdog doesn't run on Microsoft Foundry or Google Cloud's Agent Platform, while the event-level watchdog runs on every provider.

Watch for one side effect: `CLAUDE_ENABLE_BYTE_WATCHDOG=0` also turns off the first-byte deadline, the timer that aborts a request when no response headers arrive.